# A pairing conversation: a service that wants its key in a custom header

Priya and Tomas run self-hosted Claude Managed Agents on Docker Compose with the egress gateway on. The gateway, `cma-egress`, swaps an environment variable credential's placeholder for the real secret.

**Priya:** The weather service reads its key from a custom header. Will the swap work?

**Tomas:** Not by default, because the gateway starts with `Authorization` only. More headers go in `egress.swap_header_names`, and for our Compose stack that means `CMA_EGRESS__SWAP_HEADER_NAMES` in `.env`.

**Priya:** So I put just the new header there?

**Tomas:** List it together with `Authorization`. The setting has to name both.

**Priya:** My Go program got a `400` when it created the credential.

**Tomas:** The error names the field that broke a rule. Our server adds its own rules, and two matter here. `networking` needs the type `limited`, with each host in `allowed_hosts` also on the server's `egress.allowed_hostnames` list. Then `injection_location` is required, and its JSON must be `{"header": true}`.

**Priya:** I can't find those names in the Go SDK.

**Tomas:** Go capitalizes them, as C# does: `Networking`, `AllowedHosts`, and `InjectionLocation`. In Java or PHP you would write `allowedHosts` and `injectionLocation`.

**Priya:** The weather host is missing from the server's list. What would an agent see if it called that host today?

**Tomas:** A `403` from the gateway, which is how it refuses unlisted hosts. Add the hostname to `CMA_EGRESS__ALLOWED_HOSTNAMES` in `.env`, with commas between hosts, and run `docker compose up -d` to apply it. On Kubernetes we would follow the steps for applying a change to the settings file instead.